`NewClient` in the `anthropic` package of the Go SDK v2 (Claude API version `2026-10-21`) returns no error. Passing it two of `option.WithAPIKey`, `option.WithAuthToken`, `option.WithConfig`, `option.WithProfile` and `option.WithFederationTokenProvider` therefore makes every request from that client fail.

```go
// Every request from this client fails
client := anthropic.NewClient(
	option.WithAPIKey(apiKey),
	option.WithProfile("work"),
)
```

Don't pass the result of `anthropic.DefaultClientOptions()` either. `NewClient` already applies it, and passing it makes the credential found in the environment count as one you passed.